**Q: Does every cache miss reason in a Claude Messages API response say how many tokens I lost out on?**

Four of the six do. In `diagnostics.cache_miss_reason`, which explains why the prompt cache couldn't fully reuse the previous request's prefix, the types `model_changed`, `system_changed`, `tools_changed` and `messages_changed` carry `cache_missed_input_tokens`. That number is the approximate count of input tokens that would have been read from cache had the prefix matched the previous request.

```json
{"type": "tools_changed", "cache_missed_input_tokens": 4200}
```

The types `previous_message_not_found` and `unavailable` have no such field, so check `type` before reading the count. Treat the figure as an estimate rather than an exact tally.